For larger builds, engineers at League hand work to Claude-based agents that code autonomously overnight, and an engineer reviews the output in the morning. One lead agent divides the job and spawns the team of agents that carries out the pieces in parallel. The internal orchestration tool behind this is called Swarm. Anthropic's case study on the healthcare company gives two descriptions of its foundation, naming Claude Code in its list of results and the Claude Platform in its narrative.